# Design note: choosing the scope of a customer-managed key before committing

**Context.** Our company uses both Claude Platform and Claude Enterprise, and we plan to protect Claude data with a customer-managed encryption key (CMEK) held in Google Cloud KMS. The two products bind a key at different levels, and neither binding is reversible, so this note fixes the order of work.

**Claude Platform.** The unit of commitment is the workspace. On the Data retention page of the Claude Console, an Organization Admin picks the workspace from the top dropdown, chooses the key under **Encryption key**, clicks **Save**, ticks the box confirming the CMEK documentation was read, and clicks **Confirm**. From then on the workspace keeps that key: there is no detaching it and no swapping it for another. The add-and-attach work can also be scripted through the Admin API, which we prefer over manual Console clicks.

**Claude Enterprise.** The unit is the entire organization, and it accepts exactly one key. The commitment happens when the key is added, and the key can then be neither removed nor replaced. Adding it also turns off or alters some features for every user.

**Shared risk.** In both products, deleting the key in Google Cloud leaves the data it protects unrecoverable by Anthropic.

**Decisions.**

1. Start on Claude Platform with one new workspace that retains data. Existing data stays under Anthropic's key, so a fresh workspace is the cleanest starting point.
2. Write the Admin API script, and require a second person's approval before its attach step runs.
3. Run the Claude Enterprise trial in a separate organization, because a trial in the production organization would be permanent and would affect all staff.
4. Add the key to the production Enterprise organization only after the trial shows which features change.